**Where can I see whether a tool call in Claude Managed Agents was permitted or blocked? Does it differ for MCP servers?**

Look at the tool-use event itself. A call to a built-in tool (one from `agent_toolset_20260401`) is reported as `agent.tool_use`, and a call to an MCP tool is reported as `agent.mcp_tool_use`. Both carry `evaluated_permission`, whose value is `allow`, `ask` or `deny`, so the same check works for either kind. They usually carry an `evaluation` field too, but not always, so treat it as optional.

The outputs come in separate events:

| Tool kind | Call event | Result event |
| --- | --- | --- |
| Built-in | `agent.tool_use` | `agent.tool_result` |
| MCP | `agent.mcp_tool_use` | `agent.mcp_tool_result` |